**My agent wrote files, then its sandbox pod disappeared. I assumed pods are throwaway, so is that work lost?**

No. In self-hosted Claude Managed Agents on Kubernetes, a session's `/workspace` directory lives on a volume. Under the chart's defaults, every session gets one of 10 GiB.

That volume remains when the session's pod goes away. Send the session another message and it finds the files where it left them.

Losing the pod is different from the events that free the volume, such as archiving or deleting the session, an error that ends it, or a retention period you configure with `dispatcher.retentionDays`, which is off by default.